A technical writer is documenting what her company's assistant can do with Zoom whiteboards. The names shown in her MCP client's interface look namespaced, and she is unsure which spelling belongs in the guide.

The `zoom-mcp/whiteboard` skill in the Zoom plugin (anthropics/knowledge-work-plugins) notes that some MCP clients namespace server tools in the UI, and it treats the raw tool names as authoritative. It gives the current Zoom Whiteboard MCP tool surface as eight tools:

```text
list_whiteboards
get_a_whiteboard
create_a_whiteboard
create_a_whiteboard_by_script
create_a_whiteboard_for_brainstorming
create_a_whiteboard_for_meeting_summary
create_a_whiteboard_for_strategy_analysis
update_a_whiteboard_metadata
```

Five of the names start with `create_a_whiteboard`, one is `update_a_whiteboard_metadata`, and the remaining two are the listing and retrieval tools. She writes these raw names into her guide, whatever her client displays.